**Our MCP server moved to a new URL. How do I point the existing vault credential at it?**

You replace the credential instead of editing it. In Claude Managed Agents (beta), `mcp_server_url` is immutable on a vault credential, as are `secret_name`, `token_endpoint`, and `client_id`. Changing any of them takes two steps:

1. Archive the existing credential.
2. Create a new credential with the new value.

Archiving purges the stored secret, and vault secrets are write-only, so you can't read the old value out beforehand. Have the secret ready from your own records. Archiving also frees the credential's key (its `mcp_server_url` or `secret_name`) for a replacement. That matters when you change `client_id` or `token_endpoint` but keep the same URL, since a duplicate key among active credentials returns a 409.